At a restaurant group, the host-stand assistant has a custom tool that puts a party on the waitlist, and someone named it `wait`. The developer now adds a slow weekly staffing forecast that should run in the background, and assumes the existing name covers what the API asks for.

It doesn't. Background calls use async tools on the Claude Messages API (Claude Opus 4.8 and newer): the application answers a call with a `tool_result` whose `status` is `"running"`, and the request must declare the wait tool:

```json
{ "type": "wait_20261101", "name": "wait" }
```

A custom tool named `wait` doesn't count as this tool, and `tools` can't contain both. Because the wait tool's `name` is always `wait`, the custom one has to change. Renaming the waitlist tool to something like `add_to_waitlist` lets the two entries sit in the same array.